Untrusted input and sensitive data in the same environment create a risk of data exfiltration once Claude is able to request URLs. That is the warning attached to the Claude Platform web fetch tool, which retrieves webpages and PDFs. Its restrictions on fetchable URLs minimize the risk without removing it, so web fetch belongs only in deployments where the environment is trusted or the data is not sensitive.